# `ANTHROPIC_BASE_URL` in the Rust MCP client

`ANTHROPIC_BASE_URL` is an environment variable that overrides the API base URL used by the Rust client in the Model Context Protocol (MCP) "Build an MCP client" tutorial, docs version 2026-07-28. It exists so the client can be pointed at a local stand-in. The `request_model` helper reads it, and when it is unset the helper uses the `ANTHROPIC_API_BASE` constant instead.

```rust
let base_url =
    std::env::var("ANTHROPIC_BASE_URL").unwrap_or_else(|_| ANTHROPIC_API_BASE.to_string());
```